Loyalty points are the next feature for a food truck ordering app. The coding agent launched its designers, builders and reviewers in a single batch, so the reviewers commented on code that did not exist yet.

Multiphase sequencing addresses this. It is one of three quality patterns named in the description of the `Workflow` tool in Anthropic's orchestration mode example for the Claude API (Python SDK, `claude-opus-5-6`). That tool runs independent subtasks as parallel agents, so dependent stages go into separate workflow calls: understand, design, implement and review, with each phase's results read before the next one starts.

The other two patterns target mistakes and gaps. In adversarial verification, a second wave of agents checks the first wave's findings against the material they came from. A completeness critic is one agent that hunts for what the others missed, such as an unhandled refund case. Every call can spawn many subagent conversations, which multiplies token usage.